**Worked example: an Admin answers a colleague's questions about feedback in Claude Console**

Priya is an Admin of her team's Claude Console account. A new engineer, Tomas, has learned that members can give thumbs up / thumbs down feedback, and he sends her three questions.

**"Who receives the thumbs up or thumbs down?"** Priya explains that this feedback is submitted to Anthropic. She adds that, as an Admin, she manages whether members of their Console organization are able to submit it.

**"How does Anthropic treat it?"** Rather than answer from memory, she points Tomas to Anthropic's Privacy Center and the article "How long do you store my organization's data?", which has more information on how feedback data is collected, used, and stored.

**"Could we turn it off, and how?"** Priya describes the procedure. She would visit platform.claude.com/settings/privacy, which is the Data retention page of Claude Console. There she would find Usage data and feedback and toggle the feedback switch. Setting the switch to off stops organization members from sending thumbs up / thumbs down feedback to Anthropic, and setting it to on allows them to send it.

After reading the Privacy Center article, the team decides that members should be able to submit ratings. Priya opens the Data retention page and makes sure the switch under Usage data and feedback is on.